A shell-exported `ANTHROPIC_API_KEY` does not override the key configured for the Deal Desk workshop apps (Claude Managed Agents, from Anthropic's `cwc-workshops` repository). Each app uses its own `.env`, a copy that the `setup.sh` script syncs from the repo-root `.env`. The shell value can't shadow it because that file is read directly by `lib/anthropic.ts`.